**Check the pinned version before switching to an Atlas key**

A Python project may pin its Voyage AI dependency to a release from before 0.3.7. That release cannot be used with a model API key from MongoDB Atlas, the credential created under **AI Model APIs** in an Atlas project. The minimum for these keys is 0.3.7, so the pin has to move to that version or a newer one. To install or upgrade the official library, run:

```bash
pip install -U voyageai
```

The package this command fetches is `voyageai`.